**Hermoso Ads Reporting: An Overview**

Hermoso Ads Reporting is a plugin for Claude, made by Hermoso AI and listed in the Claude marketplace. Its listing describes it as bringing ad reports and website analytics together in one answer, so that a user can see what to scale, pause or fix. The plugin is read-only, and using it requires a Hermoso account, which is free to start.

Two kinds of data feed those answers. The first is campaign and ad performance, taken from the user's own connected ad accounts. The supported advertising platforms are Meta, Google Ads, LinkedIn, TikTok, Microsoft Advertising, Reddit, Pinterest, X and ChatGPT Ads. The second kind is website traffic, which the plugin reads from Google Analytics 4 and Search Console.

The package has four parts. One is a connection, itself called Hermoso Ads Reporting, that connects to app.hermoso.ai. The other three are components named ads-report, campaign-analyst and site-analytics.

In the marketplace, the plugin appears under the categories Marketing, APIs and Websites. Its developer tier is Verified, the label for plugins that come from developers whose identity Anthropic has verified. In this case the developer is Hermoso AI.